`finalMessage.usage.output_tokens` is where the output token count appears once a Claude stream in the TypeScript SDK has been consumed. The pattern has three steps: open the stream with `client.messages.stream()`, iterate over its events with `for await`, then await `stream.finalMessage()` to get the complete message and read its `usage`. The example below sends a greeting to Claude Opus 5.6.

```typescript
const stream = client.messages.stream({
  model: "claude-opus-5-6",
  max_tokens: 64000,
  messages: [{ role: "user", content: "Hello" }],
});

for await (const event of stream) {
  // Process events...
}

const finalMessage = await stream.finalMessage();
console.log(`Tokens used: ${finalMessage.usage.output_tokens}`);
```